**Two attorneys looked at the same Claude summary and disagreed about whether it was good. Can't we just sort out evaluation after launch?**

It is better to establish success criteria before you build legal summarization with Claude, and your attorneys' disagreement shows why. Evaluating summary quality is notoriously challenging. Unlike many other natural language processing tasks, it often lacks clear-cut, objective metrics. The process can be highly subjective, because different readers value different aspects of a summary. Success criteria are the agreed standards you judge each summary against, such as factual correctness or conciseness. Setting them first gives both attorneys, and your developers, the same definition of a good result.